Two engineers on a genealogy app disagree about how to look at HTTP headers from the Claude API. One wants the whole response in hand immediately. The other wants to inspect headers first and read the body later.

The Anthropic Python SDK has a property for each approach, and they differ in timing. `client.messages.with_raw_response.create(...)` reads the full body when the request is made, unless the method streams its result, as it does with `stream=True`. `client.messages.with_streaming_response.create(...)`, which must be used as a context manager in a `with` block, reads the body only once code calls a method such as `.json()`, `.iter_lines()`, or `.parse()`.

The first engineer's need matches `.with_raw_response`, and the second's matches `.with_streaming_response`. If the app later wants Claude's output streamed as events, that is a separate SDK feature, distinct from streaming the raw response body with `.with_streaming_response`.